Two prospects are on a business development rep's list this morning. One opened his email and said nothing, the other wrote back, and a third person from last week sat through a call. He wonders how to rank them. The Contact Signals Interpretation Guide in the Common Room plugin, a partner-built plugin in Anthropic's knowledge-work-plugins repository, covers these cases under activity signals.

An email open or reply means the contact is actively aware of the seller's organization, and a reply shows higher intent than an open. So the prospect who answered shows more intent than the one who only opened. An attended meeting means that a relationship is established. For that third contact, the guide says to note the meeting type, giving a demo and a QBR (quarterly business review) as examples, so the rep records which kind of meeting it was along with the attendance.